# Troubleshooting: Claude for Android does not show up in the Play Store

**Symptom**

You want Claude for Android, Anthropic's Claude app for Android devices, but you cannot locate it in your Play Store.

**First, confirm the search term**

The phrase to search for in the Play Store is "Claude by Anthropic." If the app listing appears for that phrase, click "Install" and the download begins. If the listing still does not appear, consider the three possible causes below.

**Possible cause 1: an unsupported version of Android**

Support for Claude for Android begins at Android 8.0 Oreo and covers the versions above it. Compare your device's Android version with that minimum. Anything older than 8.0 is an unsupported version, which may be why the app is missing.

**Possible cause 2: an unsupported region**

You may be located in a region that is not supported. See https://support.claude.com/en/articles/8461763 for more on regions.

**Possible cause 3: an unsupported device**

The device itself may be unsupported. This is a cause in its own right, separate from the Android version and the region.

**Reading the results**

Meeting the Android 8.0 Oreo requirement rules out only the first cause. A person with a supported Android version can still be unable to find Claude for Android because of their region or their device.